The `type` field inside `auth` is fixed for the life of a Claude Tag Bundle credential. Any update through the Claude Tag API (beta, Claude Enterprise organizations only) that includes `auth` must also carry the credential's existing `type`, as in this body for a `basic` credential:

```json
{"auth": {"type": "basic", "username": "YOUR_USERNAME", "password": "YOUR_PASSWORD"}}
```

Using a different type means deleting the credential and adding another.